**New to this. I turned on fallback, Claude replied with something like "I can't help with that," and no second model was tried. Is fallback broken?**

Probably not. An answer that declines in ordinary text doesn't trigger fallback on the Claude API. Fallback, the retry on another model, is for classifier refusals, where a safety classifier stops the request and the response carries `stop_reason: "refusal"`.

To tell which kind you received, check the stop reason. With the Python SDK, given the `response` from `client.messages.create(...)`:

```python
if response.stop_reason == "refusal":
    print("Classifier refusal")
else:
    print("Not a classifier refusal")
```

If the second branch runs and the text declines, the wording of the reply is the decline, and no fallback attempt follows from it.